# Decision guide: how should people get a plugin marketplace hosted on GitHub Enterprise Server?

Claude Code and claude.ai can both use a plugin marketplace, a repository that catalogs plugins, kept on a self-managed GitHub Enterprise Server (GHES) instance. This support is for Team and Enterprise plans. The routes differ in whose credentials fetch the repository.

**Choose claude.ai organization plugin settings when users should not have to connect their own accounts.** A user who wants the marketplace without linking a GitHub Enterprise account asks an Owner to add it there. Once it is added, nothing is needed per user. The person adding it needs a connected GitHub Enterprise account with read access to the repository, and the organization's GitHub App must be installed on that repository.

**Choose claude.ai user settings when each person can connect their own GitHub Enterprise account.** Without that link, the add fails with a vague message such as "Marketplace couldn't be added", even though the instance is configured and coworkers are connected. Elsewhere on claude.ai, "Repository not found. If it's private, GitHub access is required" usually means the same thing.

**Choose `extraKnownMarketplaces` in managed settings when developers' machines have git access to the GHES host.** Claude Code clones with the credentials already on each machine. A machine without them fails with no prompt, and the explanation is on the **Errors** tab of `/plugin`.

**Choose `/plugin marketplace add` for a single machine.** An SSH address such as `git@github.example.com:platform/claude-plugins.git` succeeds only if the host is in `known_hosts`, because Claude Code runs git non-interactively. HTTPS with a git credential helper avoids that condition.